**Keeping personal preferences out of a shared agent**

Fatima tests her university lab's Claude Agent SDK analysis agent on her own laptop. Her personal instruction file for Claude, full of private style preferences, gets loaded into runs, so her results differ from a colleague's. She has been renaming the file before each test.

The Agent SDK offers two switches for CLAUDE.md, the instruction files that Claude Code adds to the conversation. Leaving `'user'` out of the `settingSources` option drops the user settings source, including its CLAUDE.md, and leaving out `'project'` does the same for the project source. This removes the whole settings source and not only the file. The other switch, `CLAUDE_CODE_DISABLE_CLAUDE_MDS=1` passed through the `env` option, turns off every CLAUDE.md file. Since Fatima wants the lab's project instructions to stay, omitting `'user'` fits her case.